**The pre-save check and when Anthropic skips it**

Anthropic's check of a **Draining** bucket before a workspace save doesn't happen on Claude Platform on AWS, or when the bucket's IAM roles have fixed names. **Draining** marks a customer-owned Amazon S3 bucket that a workspace once used and none uses now. In those two cases, the save can go through although Anthropic can't write to the bucket. With Enterprise Frontier Safeguards (EFS, beta), never select a bucket for a workspace while its roles are missing.